Mechanics using a repair shop's diagnostic tablet ask Claude for step-by-step guidance, then stare at a spinner until the entire answer lands. The developer, who sends raw HTTP requests to Google Cloud, wants the text to show up while it is being written.

On Claude Models on Google Cloud (Google managed), streaming and non-streaming requests use different endings on the Agent Platform endpoint URL. The tablet's current calls go to a URL that ends in `:rawPredict`, the suffix for non-streaming requests. A streaming request goes to a URL that ends in `:streamRawPredict` instead.

The developer therefore points the live guidance feature at `:streamRawPredict` and keeps `:rawPredict` for jobs that need only the finished reply, such as end-of-day summaries. In these hand-built requests, the URL names the model, so `model` stays out of the body, and `anthropic_version` goes in the body.